Yesterday a developer submitted the OAuth app for his podcast-notes service, and today he wants to know whether listeners can log in with Claude yet and where the answer will arrive. For Sign in with Claude, a beta service, the app's status tells him.

After submission the status is **In review**, unless Anthropic approves the app immediately. The app's test users can keep signing in while it waits, so his team can go on checking the flow. Anthropic usually sends the result by email to the person who published the app, in this case him.

There are two outcomes. **Active** means that any Claude user can sign in. **Not approved** means that sign-in stays limited to test users, and the way to request another review is to contact Anthropic support.